What happens to a session that is in progress in a Slack support channel when an administrator attaches new tools to that channel? It is told that its access changed. The same goes for sessions running in a workspace when the attachment is made there. The tools arrive as a Bundle, a named set of access for Claude, attached through the beta Claude Tag API for Claude Enterprise organizations only, and the notice comes from Claude Tag.